**Briefing: How Claude Changed Engineering Roles at Mercado Libre**

*Basis: Anthropic's customer case study of Mercado Libre's use of Claude Code.*

**Who writes the code.** During 2025, roughly 40% of what Mercado Libre released to production was Claude-written, with a human engineer reviewing it before it shipped. The case study reports that by 2026 human-written code was the exception rather than the norm.

**Who reviews and migrates.** Large changes moved to agents, with people keeping oversight. In the year leading up to the case study, these agents reviewed more than half a million code submissions and moved roughly 9,000 services onto newer platforms. The case study presents this as Claude running the company's wide-scale autonomous changes.

**What happened to managers and senior staff.** The shift reshaped the development team, and 30% of managerial roles were contributing code again. A quote in the case study states the effect on experienced engineers: "Productivity gains with AI have put our most senior engineers back to building code, not just reviewing it."

**What the company intended next.** Two plans were stated as goals rather than results. The first was a near-term target of 90% of coding running autonomously, a figure that includes the full pull-request review process. The second concerned job structure: Mercado Libre planned to fold its backend, frontend and database roles, then separate, into a single builder role. Agents would cover the gaps left by that consolidation.